Planning an automation in Brevo involves several decisions: which verified triggers start it, what delays and splits it contains, how re-entry and exit rules work, and which messaging channel suits it. A plugin in the Claude marketplace, Brevo Skills – Automations.app, includes a skill that plans automations with all of these elements. That skill is called brevo-automation-workflows.